**Q: Our Claude Code `modelPricing` rows were written a while ago with a single `cacheWrite` rate. A colleague says that field is dead now and the rows are invalid. True?**

No, those rows still work. Each row under `overrides` in the managed `modelPricing` setting needs five rates: `input`, `output`, `cacheRead`, `cacheWrite5m`, and `cacheWrite1h`. The exception is the legacy `cacheWrite` field, which fills in whichever of the two cache write rates you haven't set. This row of sample contracted rates is therefore complete:

```json
{
  "modelPricing": {
    "overrides": {
      "claude-sonnet-4-6": {
        "input": 2.4,
        "output": 12,
        "cacheRead": 0.24,
        "cacheWrite": 3
      }
    }
  }
}
```

Keep `cacheWrite` if any machine runs a Claude Code version before v2.1.334, since those versions require it.